The frontend design skill, a set of design instructions that Claude loads on demand, was shown in three comparisons in Anthropic's November 12, 2025 article "Improving frontend design through Skills." Each used the same prompt without and with the skill. A SaaS landing page went from Inter, a purple gradient and a standard layout to distinctive typography, a cohesive color scheme and layered backgrounds. A blog layout went from default system fonts on flat white to an editorial typeface with atmospheric depth and refined spacing. An admin dashboard went from standard components with minimal visual hierarchy to bold typography, a cohesive dark theme and purposeful motion.